Prebuilt slots are the full report viewer's mechanism for showing artifacts in a `/claude-api hillclimb` eval of a Claude app. They cover three things: input artifacts declared on a `results.jsonl` row, output artifacts declared on a trace turn, and rich content such as fenced `html`, `svg` or `json` blocks in the response text. All of them render in the Transcripts tab. The eval runner's only task is to fill the slots, with no rendering code of its own. The lite report renders none of them.